**Turn five needs a tool that turn one never declared**

Imagine an agent several turns into a server-stored conversation on the Claude Messages API, using the message threads beta (`message-threads-2026-08-12`). Every request after the first is a continue request, which holds only new messages; putting `tools` in it, even as `null`, returns a 400. No later turn on that thread can introduce another tool. Conversations with async tools are affected directly: they must list the wait tool up front, in the `tools` of the request that sends `"thread": {"type": "create"}`.